After a laptop went missing, an architecture firm rotated the encryption key for its self-hosted Claude Managed Agents deployment and considered the incident closed. A gap remains. Someone holding the earlier encryption key and an old database backup is still able to sign workers' tokens, so the signing key needs replacing as well.

The time to do it is during the upgrade, immediately after the database backup. First confirm that no server is still running. Then run this statement in the database:

```sql
DELETE FROM store_config WHERE key = 'worker_token_key';
```

Nobody has to generate a replacement by hand, since the new release makes a fresh key at startup. This step applies when the encryption key was rotated because it might have leaked.